Before automated issue triage with Claude Code Action can work as documented, a repository needs two files of its own: `scripts/gh.sh` and `scripts/edit-issue-labels.sh`. Anyone setting this up can find examples in the claude-code-action repository under `scripts/`. These two scripts are also what Claude is permitted to run, which the Issue Auto-Triage and Labeling workflow declares through `--allowedTools` in its `claude_args` setting.

```text
--allowedTools "Bash(./scripts/gh.sh:*),Bash(./scripts/edit-issue-labels.sh:*)"
```